`api_key_id`, `workspace_id`, `service_tier` and `context_window` are among the values that `group_by[]` accepts, alongside `model`, on the usage endpoint of Claude Platform's Usage and Cost Analytics API. Each one breaks the token counts down along that dimension. A split by workspace looks like this:

```
GET /v1/organizations/analytics/usage
  group_by[]=workspace_id
```

A Claude Enterprise organization is the exception for three of them: it cannot split its usage by API key, by workspace or by service tier.